**The Explore subagent in Claude Code**

Explore is a Claude Code subagent introduced in version 2.0.17, released on October 15, 2025. It was launched as powered by Haiku, and its job was to search through the user's codebase efficiently in order to save context. Its debut came in the same release that put Haiku 4.5 into the Claude Code model selector.